**Can a key with `read:org_audit` change anything?**

*Our auditor finds stale member accounts in Claude Enterprise. Could the same Enterprise Admin API key remove them? It has `read:org_audit`.*

No. On an Enterprise Admin API key, `read:org_audit` is a read-only scope, and its intended use is security audits. It lets the auditor inspect data through the read endpoints of several APIs, including Admin API user management, but it grants no ability to modify that data.

Removing a member is a write action. The scope for it is `write:members`, which covers changing member roles, removing members, and creating and withdrawing invites. With `read:org_audit` alone, your auditor can find those accounts and report them, but the removal needs a key that holds `write:members`.